A request that Claude refuses ends there when nothing extra has been configured: the Claude API does not pass it to a different model on its own. Getting a second model to take over requires the developer to opt in to refusal fallbacks. For C# code on the Anthropic SDK, opting in means either setting `Fallbacks` with the `server-side-fallback-2026-07-01` beta on a `client.Beta.Messages` call, or adding a `BetaRefusalFallbackHandler` to the client's `Handlers`.